**Same rule, different behavior after an update**

Two site reliability engineers share an allow rule for Claude Code's `Monitor` tool. Both work in auto mode, the permission mode where a classifier model reviews actions instead of the user. On one laptop the rule approves Monitor commands outright, and on the other it has no effect.

The Claude Code version explains the difference. From v2.1.236, Claude Code drops `Monitor` allow rules on entering auto mode, because it runs Monitor commands through the shell. Before v2.1.236, it left those rules in effect, so a rule matching the whole tool approved Monitor commands without classifier review.

The engineer on the older version should update to v2.1.236 or later to close that path around the classifier. The rule itself can stay, since Claude Code restores dropped rules when the session leaves auto mode.